Refining a custom skill in a Claude chat can happen directly in the skill's files, which open next to the conversation. For a skill made of several files, such as skill.md plus a reference file, requests can be left in each file and submitted as one batch that Claude handles in a single pass. Each request is made the same way: select the passage that needs changing, then type the instruction after clicking "Edit with Claude."